**Q: Claude keeps knowing which file I have open in VS Code even when my question is about something else entirely. How, and can I turn that off?**

The Claude Code VS Code extension adds the path of the file open in your editor to the messages you send. That behavior comes from `claudeCode.attachOpenFile`, which defaults to `true` and is available in extension v2.1.271 or later.

Turn the setting off and the path stops being attached on its own. One case remains: when you select text in the editor, the file's path is added along with that selection. Whether selected text gets attached is controlled by a separate setting, `claudeCode.attachSelection`.